**Language context and tool removal: two fixes for Claude Fable 5.1 false positives**

Language context and tool removal address different causes of mistaken blocks by Claude Fable 5.1's safety classifiers. Language context applies to lesser-known programming languages: tell the model what the language is and how it works, for example by giving it access to the language's documentation. Tool removal applies to tools that return base64-encoded data into the model's context. Such output can trigger a false positive, and taking those tools away is the recommended fix.